**Q: I found SEP-1850 while reading about MCP governance. Can I treat it as the current rulebook?**

Treat it as a historical record. SEP-1850, titled "PR-Based SEP Workflow", is a Model Context Protocol (MCP) SEP, one of the project's numbered proposals, and its type is Process. It was created on 2025-11-20 and accepted on 2025-11-28 through a vote in Discord that came out 8 Yes, 0 No and 0 Absent.

Its status is Final, and it is preserved to show the design as it was accepted. Any change made to the protocol after finalization does not appear in SEP-1850. For authoritative requirements, go to the current MCP specification and its changelog.